Faster project delivery, advanced UX flows and internal dashboards that track how a campaign or release performed are the internal jobs for which Notability, the note-taking app company, relies on Claude Code and Claude Enterprise. Marc Provost, its Chief Product Officer, described the change in terms of shared knowledge: information once held in "one person's head or a buried Slack thread" now sits in a single place "that Claude reads and writes as naturally as we do."